# Lab exercise: assemble the Linked billing button from its parts

**Objective.** Build the HTML that lets a user begin approving Linked billing from your application. The feature belongs to Claude Platform OAuth, a Beta Service that can change during the beta and might not be suitable for production use.

**Part 1: the link.** Write an `<a>` element with `class="claude-button"`. Set its `href` to the route on your back end that starts the approval. Anthropic's sample calls this route `/claude/billing/link`.

**Part 2: the logo.** Inside the link, before any text, add an inline `<svg>` with the SVG namespace, `viewBox="0 0 24 24"`, a width and height of `20`, and `aria-hidden="true"`. Give it one `<path>` whose fill is `#D97757`.

**Part 3: the words.** After the closing `</svg>`, type the phrase for this button: Link your Claude organization.

**Expected result.** The `d` value below is cut short for reading; a working button needs the complete value from Anthropic's sample.

```html
<a class="claude-button" href="/claude/billing/link">
  <svg xmlns="http://www.w3.org/2000/svg" viewBox="0 0 24 24" width="20" height="20" aria-hidden="true">
    <path fill="#D97757" d="M11.376 24L10.776 23.544 ... L11.376 24Z"/>
  </svg>
  Link your Claude organization
</a>
```

**Part 4: the styles.** This markup is only half of the button, because it relies on the Claude button CSS. Place that `<style>` block in the page's `<head>`, or move its rules into your style sheet if your Content Security Policy doesn't allow inline styles.

**Part 5: the terms.** The finished button shows the Claude name and logo. Read the Linked Billing Beta Terms at https://www.anthropic.com/legal/linked-billing-terms for how you may use them.

**Check yourself.** Confirm that the logo comes first and the label second, that there is exactly one path, and that the `href` is a route on your back end.